Mei, a backend engineer at a recruiting startup, has a server that receives event notifications from her Zoom Team Chat app. She wants to check the signatures on those incoming messages and needs to know which setting to use and where to get it. The Team Chat environment variable reference in the partner-built Zoom plugin, from Anthropic's knowledge-work-plugins repository, names `ZOOM_SECRET_TOKEN` for event/webhook signature verification. It marks the key as recommended.

To find the value, Mei opens Zoom Marketplace and goes to Event Subscriptions -> Secret Token. She stores it in her `.env` file:

```
ZOOM_SECRET_TOKEN=
```

The same reference says to prefer this secret-token signature verification over the legacy verification token, `ZOOM_VERIFICATION_TOKEN`.